A backend engineer is about to set up his app's permissions and wonders whether one broad permission will cover every call he plans to make to Zoom's Virtual Agent service. The Zoom plugin's Virtual Agent reference says scopes work at a finer level. In the Zoom Virtual Agent API, scopes, the named permissions an app requests, are defined per operation, and the scope names are frequently granular.

The reference's endpoint tables list methods, paths, summaries and operation IDs but no scopes. Its advice is to check the Zoom API Hub operation page for the exact scopes before implementation. For an app that both reads articles with `GetArticles` and pulls transcripts with `GetZVATranscripts`, the engineer looks up each of those operations on the API Hub separately and notes the scopes shown there before writing code.